**Do files have to be stuffed into the tool call itself?**

I want users to hand my Claude connector a file and get one back. I figured I'd have to encode the bytes into the tool arguments and the result.

**Answer:** There is a feature for this, called file transfers. With file transfers, a tool on your MCP (Model Context Protocol) server can receive a user's file from Claude or return a file to Claude, and the bytes stay outside the tool call and its result. It works in both directions, for uploads and for downloads. One obligation comes with it: once your server advertises file transfers, it must also follow the limits on file transfers, in addition to the usual tool result size and timeout limits.